The `data` array returned by the Claude API's List Connector Request Requesters endpoint holds one object per request for a directory connector. Each object's `type` is always `connector_request_requester`. `actor` is the member who asked, given as a `user_actor`, and `created_at` is the RFC 3339 time of asking. The remaining fields are `directory_connector_id`, `resolution_id`, `resolved_at`, `resolved_by` and `status`. The endpoint belongs to the Connectors API, in beta for Claude Enterprise organizations only and not available where HIPAA readiness is enabled.